By the fortieth exchange, a car-repair diagnostic assistant feels sluggish. Each call uploads the entire conversation again, and mechanics wait longer for the first word of the reply.

Message threads on the Messages API target this pattern. They launched in beta on November 2, 2026, with this beta header:

```
message-threads-2026-08-12
```

With a thread, the API kept the conversation on the server, so each later request sent only the new messages. Long conversations and agent loops got smaller requests and a lower time to first token, which is the delay before output begins.

Threads were short-lived. A thread expired 5 minutes after its last request and was deleted no more than 1 hour after its last use. A mechanic who spends twenty minutes under a car returns to an expired thread, so the app should keep its own copy of the conversation.